**What makes an agent a sub-agent in Claude Managed Agents**

An agent becomes a sub-agent by being listed on a coordinator; it is otherwise an agent like any other. Anthropic's research-desk workshop, in the cwc-workshops repository on GitHub, teaches this by having participants build a filing analyst that coordinates two specialists. Its multiagent coordinator roster names those two specialists and adds `{ type: "self" }`, and the analyst also gets the edgartools skill attached. Participants write this in Act 2, "Staff the desk", in the `src/lib/provision.ts` stub labelled TODO(workshop-3).